**Q: Why would Anthropic need permissions on a bucket it no longer writes to? We've moved every workspace off ours and I'd like to tidy up IAM.**

A: There are two jobs left: reading what's stored and deleting what has expired. With Enterprise Frontier Safeguards (EFS, in beta) customer-owned storage on Google Cloud, Anthropic still needs its access for those after the writes stop.

Tidy up in this order. First, stop any pipeline from applying the Terraform setup file, because a `terraform apply` creates Anthropic's grants again. Next, talk to your Anthropic account team and wait for their answer. Once the team confirms that Anthropic has stopped using the bucket, remove only Anthropic's grants. An empty stream of new objects, or a **Draining** status in the Claude Console, doesn't replace that confirmation.